`requests` is the argument that `client.messages.batches.create()` takes to submit a Message Batch in the Anthropic Python SDK, where batch processing lives under `client.messages.batches`. Each item in the list pairs a `custom_id` identifier with a `params` object. The contents of `params` are the standard Messages API request parameters, such as `model`, `max_tokens` and `messages`.

```python
from anthropic import Anthropic

client = Anthropic()
client.messages.batches.create(
    requests=[
        {
            "custom_id": "my-first-request",
            "params": {
                "model": "claude-opus-5-6",
                "max_tokens": 1024,
                "messages": [{"role": "user", "content": "Hello, world"}],
            },
        },
    ]
)
```